Asking the user before each multiagent workflow becomes unnecessary once an orchestration mode is active in a Claude API agent. The orchestration tool's description directs the model to write and run a workflow for any substantive task, and Anthropic's Python example adds, in its `MODE_ENTER` system message, that solo work is kept for conversational or trivial turns. When the mode is off, the direction no longer applies. The mode depends on mid-conversation system messages, which not every model and platform supports. This mode-bound permission is called standing consent.